A foundation officer reviewing health grants wonders whether late clinic reports do real harm, since the figures turn up eventually. Kristy Crabtree, global lead of technology for programs at the International Rescue Committee (IRC), explained the cost in the IRC's Claude Enterprise case study. Health programs are seasonal, she said, and windows for intervention close: "You might catch something, but it's too late to do anything about it." She also gave the size of the data problem: "It's close to 2000 healthcare facilities in sub-Saharan Africa that have the same problem." According to the case study, standardizing the data was never a realistic option. Crabtree said that Claude instead created an opportunity to build flexible tools that help teams make better use of the data already available to them.